A staff engineer dispatches background work from Claude Code's agent view, the list of sessions opened with `claude agents`. She wants the sessions she sends off to have access to a shared library folder, her team's MCP servers and a chosen model.

Claude Code 2.1.142 added eight flags to `claude agents` that configure dispatched background sessions:

```
--add-dir
--settings
--mcp-config
--plugin-dir
--permission-mode
--model
--effort
--dangerously-skip-permissions
```

For her setup, she passes `--add-dir` for the library folder, `--mcp-config` for the servers and `--model` for the model when she starts `claude agents`. The other flags cover settings, a plugin directory, the permission mode, the effort level and skipping permissions.